When a Model Context Protocol (MCP) server on specification 2026-07-28 completes an operation successfully, its reply needs the originating request's `id` and a `result` object. The server is free to structure that object however the operation calls for, provided a `resultType` string is present in it. Such a reply is called a result response. A minimal one answering request `1` looks like this:

```json
{ "jsonrpc": "2.0", "id": 1, "result": { "resultType": "complete" } }
```